A Claude Code mod is a plugin whose JavaScript or TypeScript event handlers run inside Claude Code, and it can step into a tool call or a request. For example, a mod can hold a tool call while it asks the user a question. It can answer a tool call without running the tool. It can also send one request to a different model.